# Worked example: tracing indemnity with the amendment-history skill

A lawyer using the commercial-legal plugin from Anthropic's claude-for-legal repository wants the current wording of an indemnity clause and runs:

```
/commercial-legal:amendment-history --provision indemnity
```

Because a provision is named, the amendment-history skill runs Mode 2, the provision trace.

**If an amendment changed the clause.** The skill tells Claude to begin with an exact quote of the original language and one plain-English sentence about it. Each amendment that touched the clause then gets an entry in this shape:

```markdown
### Amendment [N] — [date], §[X.X]

**Was:**
> "[exact quote of prior language]"

**Now:**
> "[exact quote of replacement language]"

*What changed:* [one sentence — practical effect on the parties]
```

Amendments that left indemnity alone are omitted altogether. The trace continues with "Current controlling language", which names the section, the document it comes from and that document's date.

**If nothing changed it.** Claude is to report: "This provision has not been modified by any amendment. Original language controls. §[X.X], base agreement, [date]."

**Watch items.** For a traced clause such as indemnity, the usual checks are whether it falls under the liability cap or is carved out, whether it was renumbered across amendments, and whether the amended wording conflicts with another provision.

**If the documents disagree.** Suppose the base agreement and an amendment conflict on indemnity. The skill does not settle which document controls, since that is a question of legal interpretation. It flags the conflict and routes it to Legal. Ambiguous amendment wording is treated similarly: the language is quoted exactly, its meaning is not inferred, and the ambiguity is flagged for Legal.